**Q: If a generated lesson lists a few misconceptions or notes that "some students may struggle", that covers anticipating struggle in the k12-teacher-skills rubrics, doesn't it?**

No. The Pedagogy (P) criteria in Anthropic's k12-teacher-skills rubrics ask for more than that, and generic "some students may struggle" language fails. Only naming "misconceptions" is too narrow as well, since that term implies incorrect beliefs. The criteria instead require attention to *points of difficulty* more broadly. A lesson has to address the patterns of difficulty, why they arise, and teacher moves for each one. The repository's evals README lists this commitment under the name "Anticipating struggle".